# Glossary of terms for recurring agent runs in Claude Managed Agents

**Scheduled deployment.** An object in Claude Managed Agents (beta, header `managed-agents-2026-04-01`) that runs an agent on a recurring cron schedule. Each firing creates a session autonomously. It suits work with a predictable cadence, such as an hourly monitor, nightly triage or a weekly compliance scan.

**`agent` and `environment_id`.** Two fields that a deployment must have. They take the same shapes as in `sessions.create`. Files, GitHub repositories, memory stores and vaults are optional additions to the bundle.

**`schedule`.** The part of the deployment that says when to fire. It has `"type": "cron"`, a cron `expression`, and a `timezone` given as an IANA identifier such as `"America/New_York"`. One minute is the finest granularity it can express.

**`initial_events`.** The events that kick off each run. An empty list is not allowed: at least one starting event has to be present, either a `user.message` or a `user.define_outcome`.

**Deployment object.** What the API returns on creation. Its ID carries the `depl_` prefix. A freshly created example looks like this:

```json
{
  "id": "depl_01xyz",
  "status": "active",
  "paused_reason": null,
  "schedule": {
    "type": "cron",
    "expression": "0 20 * * 5",
    "timezone": "America/New_York",
    "last_run_at": null,
    "upcoming_runs_at": ["2026-05-09T00:00:00Z", "2026-05-16T00:00:00Z", "2026-05-23T00:00:00Z"]
  }
}
```

In this object the three submitted schedule fields come back unchanged, joined by `last_run_at` and the list of next fire times in `upcoming_runs_at`.